**I set `egressGateway.ownAPIPortPolicy: true` and allowed our load balancer on 8400. That covers it, I think?**

That covers one source out of three. On a self-hosted Claude Managed Agents deployment on Kubernetes, this setting in `cma-server-values.yaml` keeps your own limit on port 8400, the server's API port, in force when the egress gateway is installed. Your policies must then admit all of these on that port:

1. Your clients or load balancer
2. The sandboxes and the dispatcher in the `cma` namespace
3. Pods in the `cma-server` namespace that carry the label `anthropic.com/role: environment`

With the setting on, a Prometheus scraper on port 9464 also has to be allowed in your own policies.